# Worked example: keeping custom skills when a Claude account joins a Team organization

Dana has a personal Claude account and has built two custom skills, meaning skills she created herself for specialized workflows. One applies her brand guidelines and the other generates customer emails. She has shared the email skill with a colleague, Luis. Her company has now set up a Team organization, and she plans to migrate her account into it.

**Before migrating.** Custom skills don't move when a personal account migrates to a Team or Enterprise organization. Dana wants both of hers, so she opens each skill in claude.ai, opens the menu at the top of its page, and selects **Download**. She does this ahead of the migration, and it gives her copies that she can upload again.

**A cleanup she reconsiders.** While tidying her list, Dana thinks about removing the email skill. Because she created it, removing it would delete it, and Luis would lose it too. Her downloaded copy would let her upload it again, but she leaves the skill alone for now so that Luis can keep using it.

**In the Team organization.** Dana uploads her two downloaded skills. For skills to work on a Team or Enterprise plan, the organization needs **Cloud code execution and file creation** and the switch for plugins and skills turned on. She may also find organization-provisioned skills there. These are skills that an Owner on a Team or Enterprise plan deploys organization-wide, so they come from the company and not from her old account.